**Converting a Claude streaming loop to async: what changes?**

*Hi! I've got a little script that streams Claude's replies with `with client.messages.stream(...)`, and I'm moving it into a coroutine. I figured I could paste the block in as it is. Right?*

Not quite. The asynchronous pattern in the Anthropic Python SDK differs in three places: it uses an async client, `with` becomes `async with`, and `for` becomes `async for`.

```python
async with async_client.messages.stream(
    model="claude-opus-5-6",
    max_tokens=64000,
    messages=[{"role": "user", "content": "Write a story"}]
) as stream:
    async for text in stream.text_stream:
        print(text, end="", flush=True)
```

The request arguments (`model`, `max_tokens`, `messages`) are the same as in the synchronous version, and `text_stream` still delivers the Claude API reply as incremental text.